Monitoring for a real-estate listing generator shows zero failed calls, yet agents keep reporting half-written property blurbs and the occasional blank one. The developer's dashboard counts only errors, so from its point of view everything is healthy.

Errors from the Claude Messages API signal that a request could not be processed. A request that succeeds can still end in several different ways, and the `stop_reason` field, present on every successful response, records why Claude stopped generating. Its value is what tells the application whether to use the output as it stands, continue the conversation, retry, or fall back to another model.

Logging it in Python takes one line:

```python
client = anthropic.Anthropic()

response = client.messages.create(
    model="claude-opus-5-6",
    max_tokens=1024,
    messages=[{"role": "user", "content": "Describe a two-bedroom flat with a balcony."}],
)
print(response.stop_reason)
```

A value of `end_turn` means natural completion, while `max_tokens` means the blurb reached the request's limit.